**The folder access tool in Chat (Claude Desktop on 3P)**

The tool for requesting folder access is removed from Chat conversations in Claude Desktop on third-party (3P), so Claude has no way to ask for a folder grant there. The app backs this up by refusing folder grants to a Chat conversation even when the request arrives through internal interfaces. Tasks and Code sessions differ, since they have access to folders that are granted to them.